A junior modeler has finished a company's spreadsheet and wants to know which share-price and financial visuals will go into the report. The chart index of the initiating-coverage skill, in Anthropic's financial-services repository, lists nine required charts of this kind. Stock price performance over 12–24 months is chart_01. Revenue gets three charts: growth trajectory (02), revenue by product (03) and revenue by geography (04), the last two being mandatory. Profitability and cash follow with gross margin evolution (10), EBITDA margin progression (11) and free cash flow trend (12). An operating metrics dashboard is chart_13, and chart_14 compares the Bull, Base and Bear scenarios. The files carry matching names, such as `chart_12_free_cash_flow_trend.png` and `chart_14_scenario_comparison.png`.